**How to keep chat search terms out of request URLs on mobile (Claude Enterprise, CMEK)**

In a Claude Enterprise organization that uses a customer-managed encryption key (CMEK), some searches put the text a member types into the request URL. Terms sent that way might be recorded in logs outside your key. Chat search in older mobile apps is one such case, and an app update resolves it.

1. **Find out which versions members run.** Chat search sends terms in the URL on Claude for iOS builds earlier than 1.260916 and on Claude for Android builds earlier than 1.261123.
2. **Update iOS devices.** Claude for iOS needs to be at 1.260916 or later.
3. **Update Android devices.** The threshold differs here: Claude for Android needs 1.261123 or later. An Android app at 1.260916 is still below it.
4. **Explain what else sends terms in the URL.** Search boxes that look up items such as projects, artifacts, or members by name also do so, both on the web and in the apps. These boxes are a separate case from chat search, and the version thresholds above concern chat search.
5. **Point out the side menu specifically.** The search panel in the side menu of the Claude mobile apps counts as one of those name-lookup boxes. What a member types there travels in the request URL and might be logged outside your key.

After these steps, chat search terms on updated phones stay out of the URL, and members know that name lookups, including the side menu panel, are handled differently.